Staff at a youth mental health nonprofit have begun using AI tools for administrative tasks and donor communications. Executive director Samuel wants clear ground rules, but a consultant's quote is far beyond his budget.

Claude Academy's "Generate an AI policy" use case fits his need. Its goal is a framework, created with Claude, that protects the nonprofit's mission, respects its community, and enables its team to use AI responsibly and effectively. Samuel describes his organization to Claude, uploads existing documents such as the code of ethics and data privacy policy, and enables web search so Claude can gather sector best practices. He asks for coverage of governance, data privacy, appropriate use cases, staff guidelines and ethical considerations. Legal compliance varies significantly by location, so legal counsel should review the policy before board adoption.